Because one grant can make a GitHub repository read-only while another makes it writable, a Claude Tag admin may need to confirm the level that actually applies in a particular channel. Go to **Claude's access > Channels** in Claude Tag admin settings and open that channel's page. A **Read-only** mark beside the repository in the page's **Claude's access** table means that no grant applying to the channel lets Claude write to it.